A freelance data consultant is about to start a research-agent container for the first time. She wants to know what she must supply, which model it will use, and how to keep its data from vanishing with the container. For the image in `claude_agent_sdk/hosting/` of Anthropic's claude-cookbooks repository, environment variables settle all three questions. `ANTHROPIC_API_KEY` is required. `MODEL` is optional and defaults to `claude-sonnet-5-5`, so she sets it only to use a different model. `CLAUDE_CONFIG_DIR` is also optional and defaults to `/data`, and the hosting README says to mount this directory for persistence. With the default left in place, she mounts `/data`. The directory's `.env.example` file covers `ANTHROPIC_API_KEY` and `MODEL`.